**Q: Three active orgs in our Claude for Government tenant. I assumed I'd set seat tiers and product access for all of them from the tenant setup wizard. Where are those steps?**

They move to the organization level. When a Claude for Government tenant has more than one active organization, the owner of each organization completes the **Seat tiers** and **Products** steps in their own organization setup wizard. The tenant setup wizard includes those two steps only in a tenant with one active organization. With three, ask each organization's owner to open their organization setup wizard and handle seat tiers, which set each person's spend limits, and the optional **Products** step, which sets the Claude products that members can sign in to.